**Four mistakes that break a Zoom RTMS signature**

Encoding the digest as base64 instead of hex, leaving stray spaces in the signed message, keying the hash with the wrong clientSecret, or putting the app's name where the clientId belongs are the errors to rule out when a handshake signature is refused. The signed message has the form `clientId,meetingUuid,streamId`, and hex output comes from `.digest('hex')`. These four checks make up the signature checklist for Zoom RTMS in the partner-built Zoom Plugin for Claude.